# Decision guide: stepping away from a Claude Code worktree session

You have a Claude Code session running in a git worktree, a separate working directory with its own branch, and you plan to return later. These questions settle what to expect.

**Will you background the session?** A `--worktree` session that you send to the background ends up with a background-session worktree. Claude Code's periodic sweep removes worktrees of that kind, along with those Claude created for subagents, after they exceed the age in `cleanupPeriodDays`.

**What is in the worktree?** Changed files, untracked files and unpushed commits all cause the sweep to leave it alone. Gitignored files don't count toward that, so copy out the ones you need first.

**Will you return through VS Code?** The Claude Code extension puts a reopened conversation back in its worktree, and does likewise when it reopens the conversation after a window reload. This works only if Claude Code created the worktree under `.claude/worktrees/` and it hasn't been removed. The worktree banner in the chat panel has an **Open** or **Open worktree** button that opens the worktree in a new window.

**Where will the session be found?** When Claude enters a worktree that Claude Code created with git, the transcript is recorded under that new working directory, matching how `/cd` behaves. `/desktop` and `--resume` locate it there. After Claude exits the worktree, the record moves back the same way.